**How the preview URL and `deploy-state` are produced**

A preview URL and a `deploy-state` value in SSM are the two results of deployment in Anthropic's long-horizon coding agent demo for re:Invent 2025 (riv2025-long-horizon-coding-agent-demo, now archived). The SSM value is written by the `deploy-infrastructure.yml` workflow after its CDK deploy step, while the URL comes from `deploy-preview.yml`, which publishes to S3 and CloudFront. Both GitHub Actions workflows share one trigger, namely the agent's git push to the `agent-runtime` branch.